A large number of files to transcribe is one signal for picking a Zoom Scribe processing mode. Another is that nobody needs the transcripts right away, and a third is that working from storage suits the project better than uploading directly. In each of these cases the partner-built Zoom plugin's Scribe skill, published in the anthropics/knowledge-work-plugins repository, points to batch mode, where work is submitted to `POST /jobs` and results come back asynchronously.